**Changing outbound access for Claude Code cloud sessions**

How to loosen or tighten the outbound connections of Claude Code cloud sessions depends on whose environment they run in. If the environment is shared with the organization (Team and Enterprise plans), the environment dialog is read-only, and an Owner must go to admin settings and make the change from the **Cloud environments** page. For an environment of your own, open it for editing and pick a level in the dialog's **Network access** selector.